In an eval built with `/claude-api build-eval` (a command of the `claude-api` skill), the runner is whatever sends each input example through the Claude app under test. Usually it is a plain Python script. It can equally be a CLI, a pytest suite, or another form that suits the project's stack. The workflow does not impose a framework. It starts by reading how the codebase is already structured and then fits the eval into that structure.